**Looking up a single plugin in a Claude Enterprise organization**

When a script already holds a plugin ID and needs that plugin's current record, such as its name or the version members are served, it can fetch just that plugin without listing the whole inventory. The lookup is a read, so an Enterprise Admin API key with `read:plugins` is enough. The Plugins API for Claude Enterprise handles it at `GET /v1/organizations/plugins/{plugin_id}`, which the Python SDK exposes as `retrieve`:

```python
import anthropic

client = anthropic.Anthropic()

plugin = client.organization.plugins.retrieve("plugin_01Hq3vX8kZcN2mB7pR4tY9wL")
print(plugin.name, plugin.served_version_id)
```